**Q: I'm guessing only the below-level worksheet gets the glossary and sentence stems when Claude tiers a social studies lesson?**

All three worksheets get them. In Anthropic's `k12-lesson-differentiation` skill, the social studies student worksheets are `worksheet_group_a`, `worksheet_group_b` and `worksheet_group_c`. Each includes a vocabulary glossary, sentence stems, an "If you finish early" anchor task and an open-ended reflective prompt. The skill ties this to rubric item O5, UDL across all tiers.

These four elements are pulled from `shared`, the content the documents hold in common, so they are identical across tiers by construction. The worksheets also contain no teacher notes, look-fors or rationale.